A travel-planning agent has stopped reaching a hotel review site. The developer checks the sandbox container for the failed request, but the web lookup was never made from there.

In Claude Managed Agents (beta), `web_search` and `web_fetch` run on Anthropic's servers, outside the sandbox where `bash` and the file tools run. Several limits apply to them, and each is worth checking:

1. The tool's own domain list.
2. The organization's web search and web fetch settings in the Claude Console.
3. In a `limited` cloud environment, the environment's allowed hosts.

The third is easy to overlook, since the tools do not run in the container. If the travel agent uses a `limited` cloud environment and the review site is absent from its allowed hosts, that can explain the block. In addition, `web_fetch` opens only URLs that have already appeared in the session.